A new model ID is the way Anthropic delivers an updated version of a Claude model. The weights and configuration of an existing ID are not updated. An application that sends `claude-sonnet-4-6` therefore keeps getting the weights and configuration that belong to that ID, and an updated version reaches the application once its requests name the new ID under which the update shipped.